**Q: `claude plugin prune` cleans up every scope in one go, right?**

No. The Claude Code shell command `claude plugin prune`, which removes auto-installed plugin dependencies that no installed plugin needs anymore, works at the scope you give it. The flag is `-s, --scope <scope>`, and it accepts `user`, `project`, or `local`. A scope names the settings file that the command writes to. When you leave the flag off, the command prunes at `user` scope.

To clear orphaned dependencies at project scope, name it explicitly:

```bash
claude plugin prune --scope project
```

The short form works too, as in `claude plugin prune -s local` for local scope.